The `execution_identity` role on an `anthropic_beta_bedrock_agent`, the Anthropic Terraform provider resource for a Claude Managed Agents agent on Amazon Bedrock, is the IAM role a session can take when its create-session request names none. It places no limit on the roles that the agent's sessions use, since a create-session request is free to name another role. It is also not the execution role of the session's sandbox.